# Decision guide: placing Enterprise Frontier Safeguards when a company has or needs a BAA

Enterprise Frontier Safeguards (EFS, in beta on Claude Platform) is not a HIPAA-eligible service. A Business Associate Agreement (BAA) with Anthropic doesn't cover it, so protected health information (PHI) must never go to a workspace that uses EFS. Accepting the terms opens EFS only to organizations that process no PHI, with or without a BAA. A company with a BAA therefore needs two homes for its work, and the choice turns on Legacy Zero Data Retention (ZDR).

**Does the company have Legacy ZDR?**

- **No.** Run EFS in an organization where no workspace holds PHI. Put the PHI workloads in a separate organization that has HIPAA readiness turned on.
- **Yes.** Run EFS in a new organization, and talk to the Anthropic account team about that organization before accepting the terms. Then answer the next question.

**Does BAA coverage rely on Legacy ZDR?**

- **Yes.** PHI workloads run in the Legacy ZDR workspace. That workspace must sit in an organization without the no-PHI record, which is the record Anthropic keeps when an organization confirms that it doesn't process PHI.
- **No.** PHI workloads go to a separate organization with HIPAA readiness on.

The HIPAA Implementation Guide at https://trust.anthropic.com/resources helps determine what a BAA covers.

**Is EFS already in use on Claude Models on Google Cloud (Google managed) or Amazon Bedrock?**

HIPAA readiness requires a BAA, and with a BAA, EFS is not currently available on those two platforms. A company that uses EFS on either one should ask its account team before turning on HIPAA readiness.